Before a new tool goes into use at his company, Tomasz, an IT administrator, writes a short entry for the internal catalogue. A colleague has asked to add a cloud backup plugin to Claude, and Tomasz needs one detail for the entry: which address the plugin talks to.

The Eon plugin in the Claude marketplace answers this under "What's included". Its connector is named Eon, and it connects to this host:

```
mcp.eon.io
```

The plugin is listed as the Eon MCP server, which exposes Eon's AI agent tools and skills for multi-cloud backup, recovery, inventory, and onboarding. Tomasz records mcp.eon.io as the address for the Eon connector and notes that the same plugin also ships five skills alongside the connector.